**Q: If I want to look things up by assignee or by sprint in Canopy's DynamoDB table, what indexes does the spec provide?**

Three global secondary indexes (GSIs) are defined in the Canopy build plan, part of Anthropic's archived riv2025-long-horizon-coding-agent-demo repository. Each has its own partition key (PK) and sort key (SK).

GSI1 serves queries by project and status, with PK=projectId and SK=status#sortOrder. GSI2 covers queries by assignee, using PK=assigneeId and SK=updatedAt. GSI3 handles queries by sprint, with PK=sprintId and SK=sortOrder. An assignee lookup would go to GSI2 and a sprint lookup to GSI3.